**Web tools and app tools compared: the Similarweb plugin for Claude**

Similarweb's entry in the Claude marketplace on claude.com describes a plugin, available to add to Claude, that provides web, mobile app and market data in real time. The tool list shows how the web side and the app side of that description compare.

**Apps.** Two tools address mobile apps: `get-app-engagement-installs-penetration` and `get-app-app-store-rank`. Both begin with `get-app-`, and the second repeats the word "app" in its name.

**Website traffic and ranking.** This group is three times as large, with six tools:

- `get-websites-traffic-and-engagement`
- `get-websites-traffic-sources`
- `get-websites-website-rank`
- `get-websites-referrals-agg`
- `get-websites-similar-sites-agg`
- `get-websites-top-sites-by-category-agg`

Some terms occur on both sides. Engagement appears in the first website tool above and in the first app tool. Rank appears in `get-websites-website-rank` for sites and in `get-app-app-store-rank` for apps.

**Site content and pages.** Four further tools concern the contents of a site. Two are named for website content, `get-website-content-subdomains-agg` and `get-website-content-technologies-agg`, and both use the singular "website". The other two are page tools, `get-pages-leading-folders-agg` and `get-pages-popular-pages-agg`. All four names end in `-agg`, a suffix that neither app tool carries.

These three groups account for twelve tools, ten on the web side and two on the app side. The plugin's other tools concern audiences, advertising and segments.